Miriam Musa's monitoring script looks up a Claude model every morning, and today it failed with HTTP status 400. Her script only printed the status number, so she cannot tell what went wrong or whom to contact.

The call is the Claude API's beta Get a Model endpoint, `GET /v1/models/{model_id}`, and it has two specific error codes that share status 400: `claude_code_key_creator_not_member` and `organization_on_hold`. Because the status is the same for both, the way to tell them apart is the response body, where the code appears as the value of `error.details.error_code`. The endpoint can also return the general HTTP errors that any Claude API method can return.

Miriam changes her script to log `error.details.error_code` whenever it is present, and to fall back to the status and body for other errors.